A one-line refusal naming `tool.run` is what a person's mod in Claude Code gets when it repeats a remembered model call that the rules do not allow; `tool.run` is where mods serve allowed calls. The verdict comes from the rules only, bypassing the person's own plugins in the user tier, and text from an `mcp__` tool headed to a shell is judged as Bash. An allowed match goes through, and a repeated `$.agent.call` gets the model call's check instead of a refusal. The sec-default mod makes this decision through `$.tool.check`.